# Questions and answers: storing tool blocks for later requests

The Messages API of the Claude API is stateless across turns, so an application supplies prior turns in `messages`. These questions concern saving tool-related blocks for the beta endpoint, `POST /v1/messages`.

**Can I reformat an advisor's redacted result before saving it?**
No. In an `advisor_redacted_result`, `encrypted_content` is an opaque string produced by an earlier response. It must be sent back verbatim, so pick a storage column that does not trim or cut it.

**Which values should my advisor error column permit?**
An `advisor_tool_result_error` has one of seven `error_code` values: `overloaded`, `unavailable`, `too_many_requests`, `max_uses_exceeded`, `prompt_too_long`, `execution_time_exceeded` or `model_not_found`.

**What do I keep from a successful web fetch?**
The success content of a `web_fetch_tool_result` block is a `web_fetch_result`. Keep its `content`, which is a document block (`BetaRequestDocumentBlock`) and not a plain string, and its `url`, which is the fetched content URL. Both are required.

**Does every fetch result say when the page was retrieved?**
It does not have to. The `retrieved_at` field is optional and may be null. When it has a value, that value is an ISO 8601 timestamp of when the content was retrieved. Make the column nullable.

**Is the tool name enough to rebuild an MCP tool call?**
No. An `mcp_tool_use` block, which represents a tool use on an MCP server, needs four fields besides its `type`: `id`, `name`, `input` and `server_name`. The `input` value is a map, and `server_name` holds the name of the MCP server. The block also accepts `cache_control`, which you can leave out.